`ANTHROPIC_API_KEY` is the environment variable that the Anthropic Python and TypeScript SDKs use by default for the API key. The default applies when no key is provided explicitly. The alternative is to pass the key as a parameter while creating a new Anthropic client. Both methods are listed in the evaluation set of the Claude Cookbook guide "Retrieval augmented generation", published July 2, 2024.